A solo practitioner who handles landlord and tenant disputes already uses Claude for everyday writing, and she wants it to work from actual American legal authority when she prepares for a hearing. She asks a colleague whether anything links the two.

The colleague points her to Midpage Legal Research, a plugin listed in the Claude marketplace. It connects Claude to four kinds of material: US case law, statutes, regulations and agency guidance. Its stated purpose is legal research and litigation work, which is what her hearing preparation involves.

Setting it up has one condition. A Midpage account is required, so she needs one in order to use the plugin. The listing is at https://claude.com/marketplace/plugins/midpage, and the page carries an "Add to Claude" link.